**Creating and organizing Lucid documents from Claude**

A new Lucid document can begin empty, through `lucid_create_blank_document`, or from a template, through `lucid_create_document_from_template`. For copying a document's style there is `lucid_copy_document_style`, and for getting its metadata there is `lucid_get_document_metadata`. Folders are made with `lucid_create_folder`, and their contents are listed with `lucid_list_folder_contents`. Claude gets these six tools through the Lucid connector in the Claude marketplace.